A QA analyst at a grocery delivery company notices that her draft tests pass even when the agent takes shortcuts. The commerce-builder plugin's `/author-commerce-evals` command sets rules for authoring cases that address this. Cases use real ids only, taken from the catalog or listings. For each behavior a case pins, the suite includes one case where that behavior would be wrong. Wherever an `expected` field such as `cart_item_count` can decide the outcome, the field is used. A rubric, which a judge model grades, must have PASS and FAIL wordings that cannot both hold. For every case, the author asks what a lazy agent would do and pins against it. The analyst revisits each draft with that last question in hand.